Yusuf is adding an undo button to a writing assistant built on the Claude Agent SDK for Python. Pressing it should return the session to just before the user's last prompt, but he worries that messages arriving in the meantime, which his app never saw, could vanish in the rewind.

Version 0.2.137 added two options to `ClaudeAgentOptions` for what it called truncating resume, meaning resuming a session with later entries cut off. `resume_session_at` forks a session at an earlier transcript entry. `resume_drops_turn` validates that only entries from a specific turn are discarded. Used together, they allow a safe rewind to before the last prompt without silently dropping unobserved messages. For his undo button, Yusuf sets `resume_session_at` to the entry he wants to fork from and uses `resume_drops_turn` to check that only the last prompt's turn is thrown away.